An agent in Claude Managed Agents (beta) needs some way to recognize the files it has been given, so upload each one under a name that describes it. Choosing a sandbox location is a separate matter that you may skip. The field for that location is `mount_path` in Python, `MountPath` in C# and Go, and `mountPath` in Java and PHP, and it is not required. When included in a Python resource entry, it looks like this:

```python
{"type": "file", "file_id": file.id, "mount_path": "/config.json"}
```